You typed one identifier to link a Google Cloud project, and Anthropic's Verification Portal now shows the project under another. Nothing went wrong. Linking takes the project ID as input, while the portal's listing of a linked project uses a different value. To confirm that an entry is yours, compare it with the project number.